Marguerite administers her agency's Claude Team plan and holds the Owner role there. The developers want Claude to comment on their pull requests, but the GitHub organization belongs to the technical director, and Marguerite is not one of its owners.

The service they are asking for is Code Review, Anthropic's hosted pull request reviewer for Team and Enterprise plans. An Owner of the Claude organization enables it. Marguerite opens the Claude Code admin settings, finds the Code review section and uses the "Allow code review" switch, which starts the setup. Normally the Owner then installs the Claude GitHub app, picks which repos it watches and decides when it runs.

Marguerite's case has one extra condition. Because she isn't also an owner of the GitHub organization, a GitHub organization owner, here the technical director, has to install and link the app first.